**Where do approvals happen when using Melio with Claude? And can I control how a vendor gets paid?**

Approvals happen in Melio. The Melio plugin for Claude lets you see which payments are waiting for approval and open those pending approvals in Melio, and that is where you approve or decline each one. As for your second question, yes: the plugin lets you set up how your vendors receive their payments. Melio, a Xero company, is the bill-payment service for U.S. small businesses and accounting firms that this Claude marketplace plugin connects to.